A macroeconomic indicator can be found in the LSEG Financial Analytics Plugin either by its mnemonic or by a description, after which the latest value or the time series is retrieved; the tool is `qa_macroeconomic`. A stock's price history, with open, high, low, close and volume (OHLCV) data plus total returns and beta, comes from another tool in the same `~~qa` category of the LFA MCP Server, `qa_historical_equity_price`.